**Outcome evaluation and compaction spans in a token sum**

*I've always summed only `anthropic.model_request` spans for Claude API token counts. That covers everything, right?*

It leaves out two span types. Among the OpenTelemetry spans that the Claude API emits (a span is one step in a traced request), three types belong in a token total:

- `anthropic.model_request`
- `anthropic.compaction`
- `anthropic.session.outcome_evaluation`

On those three, add up `gen_ai.usage.input_tokens` and `gen_ai.usage.output_tokens`. Don't widen the filter to other API spans: a request's tokens can appear on several of its spans, so including more types counts the same tokens again. For a request that has no API spans at all, use the Anthropic SDK's `anthropic.messages.create` span of kind `CLIENT` instead.